**Fixing reachable vulnerabilities first**

So that teams can start with the vulnerable code an attacker can actually reach, every reported issue carries an account of how an attacker could get to it, along with a severity rating measured against the threat model of the project. A diagram of the attack path can be included too. Claude Security attaches these details to its findings, as Anthropic described on October 21, 2026.